A developer paying for more reasoning than routine Claude Messages API requests need should begin by lowering effort, which reduces how readily and deeply Claude thinks. Switching thinking off entirely is an option on just a few models, and it ranks behind reduced effort as a first move. On models that accept the value, the off switch is `thinking: {"type": "disabled"}`.